Worried about startup time, an engineer on a real-estate listings site plans to build a mirror of the main codebase so that each pull-request review does not begin with a slow download.

Claude Managed Agents (beta, header `managed-agents-2026-04-01`) already addresses repeated use. GitHub repositories mounted into a session sandbox are cached, so future sessions that use the same repository start faster. The engineer creates each review session with the ordinary `github_repository` resource, shown here in Python with an existing agent and environment:

```python
session = client.beta.sessions.create(
    agent=agent.id,
    environment_id=environment.id,
    resources=[
        {
            "type": "github_repository",
            "url": "https://github.com/org/repo",
            "authorization_token": "ghp_your_github_token",
        },
    ],
)
```

The speedup applies to later sessions that name the same repository, so it shows up in the reviews that follow the first mount.